# Questions and Answers: OAuth Fields That Auto-Connect Requires in Claude Desktop

**What are the two Auto-connect switches for?**
**Auto-connect** and **Auto-connect with your identity provider** give users a connection to a managed MCP server without a click. They are among the OAuth fields of a server set to **Bring your own client** and work in Claude Desktop 20.10192.0 or later. An administrator turns on one of them and completes the fields that it requires. **Auto-connect** uses the Windows account, so macOS and Linux users still click.

**Can Scope stay empty?**
Not with either switch. **Scope** lists space-separated scopes for the authorize request, and it is also required with **Tenant ID** or **Omit resource parameter**. Outside those cases an empty field is allowed, and Claude Desktop requests the scopes that the server advertises.

**Is Authorization server needed?**
That depends on the switch. **Auto-connect with your identity provider** always requires it. **Auto-connect** requires it as a single entry unless you set **Tenant ID**, or both **Authorization URL** and **Token URL**. **Omit resource parameter** follows the same rule as **Auto-connect**.

**When else is Authorization server mandatory?**
Any entry with a client secret or a client secret helper script needs it. Where nothing requires it, you can still set it to pin sign-in to a known issuer.

**When would Authorization URL and Token URL be used?**
They serve an identity provider that publishes no discovery document. Both HTTPS endpoints go in as a pair, and the console hides the two fields while **Tenant ID** or **Authorization server** has a value.